# Interview question: turning free-text feedback into data with Claude

**Question.** A web shop collects short comments from buyers. How would you have Claude sort them so that a Python program can act on the result?

**A strong answer.** I would use structured outputs, the Claude Platform feature in which the request carries a JSON schema and Claude's response follows it. Each comment then comes back as JSON with named fields, which is what downstream code needs. In the Python SDK I would describe the shape with Pydantic and call `client.messages.parse()`:

```python
from pydantic import BaseModel

client = Anthropic()


class Classification(BaseModel):
    category: str
    confidence: float
    tags: list[str]
    sentiment: str


feedback_text = "Great product, but the delivery was slow."
response = client.messages.parse(
    model="claude-opus-5-6",
    max_tokens=1024,
    output_format=Classification,
    messages=[{"role": "user", "content": f"Classify this feedback: {feedback_text}"}],
)

print(response.parsed_output)
```

**Follow-up: what exactly goes into `output_format`?** The class does. `Classification` is a subclass of Pydantic's `BaseModel`, and it is passed by name, without parentheses. That class determines the shape of the answer from `claude-opus-5-6`.

**Follow-up: must every field be text?** No. This schema combines three types. The fields `category` and `sentiment` are strings, `confidence` is a float that holds a numeric score, and `tags` is a list of strings.

**Follow-up: where do you read the result?** After the call returns, the classification is read from `response.parsed_output`, which the last line prints.

**What the interviewer listens for.** A good candidate names structured outputs as the feature, distinguishes `output_format` (the argument going in) from `parsed_output` (the attribute coming out), and knows that a single schema can hold strings, a number and a list together.